Enrichley is a plugin listed on the Claude marketplace for working with business-to-business (B2B) leads. Its listing describes the job in three verbs: find, enrich and validate. All of this happens inside Claude, through four features named People Search, Company Lookalike, Email Finder and Email Validation. Enrichley presents the plugin as a way to turn Claude into a lead-generation workspace built around a company's best customers.